**Q: When does the frontend-design skill allow those 01 / 02 / 03 markers you see on so many landing pages?**

Only when the content really is a sequence, such as a stepped process or a timeline. The frontend-design skill in anthropics/claude-plugins-official notes that many generic designs use numbered markers, and it tells Claude to check that the content is a sequence before adding them.

That rule comes from a broader principle in the skill: "Visual structure is information." Structural devices such as outlines, borders, numbering, eyebrows (small labels set above headings), dividers and labels should encode something useful about the content and should not be there to decorate it.